**Finding a homemade reviewer in the cost data**

Noor, a mobile developer, wrote her own Claude Code subagent called `accessibility-checker`. She searches her team's cost chart for that name and finds nothing, though other agents are listed plainly.

The chart groups by `agent.name`, an attribute on Claude Code's OpenTelemetry cost counter `claude_code.cost.usage` that holds the subagent type that issued the request. Built-in agent names appear verbatim, and so do agents from official-marketplace plugins. Other user-defined agent names, hers included, are replaced with `"custom"`. When a request was not issued by a named subagent type, the attribute is absent.

Noor's spending is therefore inside the `"custom"` group, together with any other user-defined agents. To see the real name, she sets this before starting Claude Code:

```bash
export OTEL_LOG_TOOL_DETAILS=1
```